Which instructions apply to deleting or renaming a Claude conversation depends on the type of product. A person on a commercial product such as Claude for Work or the Anthropic API should look to the separate documentation for those products. A person on a consumer plan such as Free, Pro or Max, including one who uses Claude Code with that account, is covered by the Anthropic Privacy Center's consumer instructions on deleting and renaming conversations.